Claude edits Excel workbooks directly and cites the cells behind each answer, according to Anthropic's guide "The AI investment firm." The guide gives three requests that analysts can make. They can ask Claude to roll a coverage model forward from the 10-Q, a company's quarterly filing. They can have it rebuild a broker's hard-coded sheet as live formulas. They can also ask it to add a sensitivity tab.